Deciding what a key may do with a Claude Enterprise organization's plugins comes down to combining permissions, because a single key can hold more than one scope. Reading plugin data and validating a marketplace (checking its content before connecting it) falls to `read:plugins`. Changing things, plus that same validation, falls to `write:plugins`, which cannot read anything back. The Plugins API accepts two further scopes for reads alone: `read:org_audit`, meant for security-audit integrations, and `read:compliance_org_data`, which belongs to the Compliance API and requires that API to be on.